**Decision guide: does a team of models deserve a preflight in a Claude cost search?**

Use this guide when an eval-driven search for a cheaper Claude app configuration has reached its final lever, multi-model topologies. The default answer is no. A topology is considered only behind a task-shape preflight, a check on whether the task fits one of three documented exceptions. In what follows, the executor is the model that carries out the work, and an advisor is a model that gives it guidance.

**Is the executor constrained to be cheap or non-Claude?** If so, one design can pay: the strong model makes a single plan call up front, and there is zero interaction between the two during the run. The executor takes the plan and proceeds alone.

**Is the executor genuinely weak?** Advisors pay off below the lead's tier, so this case earns a preflight. The benefit has a floor, so it should not be assumed to hold for an arbitrarily weak executor.

**Does the task have a visible, checkable artifact?** This case qualifies because verification transfers between models, while capability does not.

If all three answers are no, stop here and keep the single-model configuration.

A yes earns a preflight and nothing more. The candidate still has to clear the model×effort frontier, meaning the cost and score results that the search already found by varying model and effort level for one model at a time. A team that merely matches a point reachable by turning the effort setting has not cleared that bar.